Two risks in a Microsoft Entra setup for the Claude API have nothing to do with which workload is calling. One is a token minted for a different application being presented for exchange. The other is a later edit to the federation issuer record, whose URL is what pins the tenant. A Workload Identity Federation rule can cover both and still fail to name any particular workload, so these checks supplement an `oid` match. The foreign-application case is handled by `audience`, and the drift case by `claims.tid`.